Four agents form the fund admin and finance ops group in Claude for Financial Services (`anthropics/financial-services`). The Valuation Reviewer ingests GP (general partner) packages, runs the valuation template and stages LP (limited partner) reporting. The GL Reconciler, named for the general ledger, finds breaks, traces root cause and routes for sign-off. The Month-End Closer handles accruals, roll-forwards and variance commentary. The Statement Auditor audits LP statements before distribution.